**Host controls and exit methods on `ZoomMtg`**

`ZoomMtg.makeHost`, `ZoomMtg.makeCoHost`, `ZoomMtg.expel` and `ZoomMtg.putOnHold` are the host controls that the zoom-meeting-sdk-web skill lists for Client View, the full-page mode of the Zoom Meeting SDK for Web. `expel` removes a participant, and `putOnHold` is called with `bHold: true`. The skill writes the argument as `userId` for `makeHost` and `expel` but as `oderId` for `makeCoHost` and `putOnHold`. Separately, `leaveMeeting` lets a user leave and `endMeeting` ends the meeting.

```javascript
ZoomMtg.makeHost({ userId });
ZoomMtg.makeCoHost({ oderId });
ZoomMtg.expel({ userId });  // Remove participant
ZoomMtg.putOnHold({ oderId, bHold: true });

ZoomMtg.leaveMeeting({});
ZoomMtg.endMeeting({});
```